# Streaming One Thread's Events in the Claude API

In the Managed Agents beta of the Claude API, a session contains threads, and the events of an individual thread can be followed live. The endpoint for this is Stream Session Thread Events:

```
GET /v1/sessions/{session_id}/threads/{thread_id}/stream
```

Two path parameters select what is streamed, and both are strings. `session_id` names the session, and `thread_id` names the single thread inside it. The response arrives as server-sent events, and it covers that one thread.

Three headers are accepted, each marked optional. `anthropic-version` is a string, `anthropic-beta` is an array of `AnthropicBeta` values, and `anthropic-workspace-id` is a string.

Every item on the stream has the type `BetaManagedAgentsStreamSessionThreadEvents`, a union of 44 event types. Its members include `BetaManagedAgentsUserMessageEvent`, `BetaManagedAgentsUserInterruptEvent` and `BetaManagedAgentsUserToolConfirmationEvent`. A client therefore has to expect many shapes on one connection.

A `user.message` event shows what one of those shapes looks like in a 200 response:

```json
{
  "id": "sevt_011CZkZGPp1iBcp4kaQSihUm",
  "content": [
    {
      "text": "Where is my order #1234?",
      "type": "text"
    }
  ],
  "type": "user.message",
  "processed_at": "2026-03-15T10:00:00Z"
}
```

The `id` here begins with the prefix `sevt_`. The `content` field is an array of blocks, in this case one text block. The top-level `type` says which kind of event it is, and `processed_at` holds a timestamp.